Three optional listing controls exist for memories, the text documents in a memory store, in the Anthropic Terraform provider's `anthropic_beta_bedrock_memory` data source: a prefix (`path_prefix`), a depth (`depth`) and a choice about including text (`view`). Left unset, that last field is `basic` and `content` comes back as `null`. Setting it to the other value, `full`, includes the content and limits a page to 20 items. All three fields belong to the nested attribute `find_one_by`.

```hcl
find_one_by = {
  view = "full"
}
```